# Practice Setting in the Corporate Counsel Plugin

Anthropic's `anthropics/claude-for-legal` GitHub repository includes a corporate-legal plugin, titled the Corporate Counsel Plugin. Its setup skill, `/cold-start-interview`, builds a practice profile by interviewing the user and writing the answers to a config file, `~/.claude/plugins/config/claude-for-legal/corporate-legal/CLAUDE.md`.

One early question concerns practice setting, meaning the kind of organization in which the user practices. The skill instructs Claude to ask it a single time, near the start, because later questions depend on it: Part 1, which collects the company profile, and the escalation question in each module both branch on the answer. Claude stores the answer on a `**Practice setting:**` line inside `## Company profile`.

Five choices are offered:

1. Solo / small firm (no hierarchy)
2. Midsize / large firm
3. In-house
4. Government / legal aid / clinic
5. "My practice doesn't fit any of these"

The choice determines what Claude asks next. A lawyer at a midsize or large firm hears questions on the approval chain, billing thresholds and who signs off above them. An in-house lawyer is asked about the escalation matrix, the identity of the GC/CLO, and the point at which something goes to the business. Someone in government, legal aid or a clinic is asked how supervision is structured and whether any restrictions apply to their practice.

The effect lasts beyond the interview. Every skill in the plugin uses the practice setting to frame escalation, the advice it gives when a matter needs someone else's judgment. An in-house user gets "loop in GC," a solo or small-firm user gets "call outside counsel," and a clinic user gets "route to supervising attorney."